Get External Key on Claude Platform on AWS retrieves one external key config from the regional host `aws-external-anthropic.$AWS_REGION.api.aws`. The curl request is signed with SigV4 through `--aws-sigv4`, supplies AWS credentials through `--user`, and adds the `x-amz-security-token` and `anthropic-workspace-id` headers.

```bash
curl https://aws-external-anthropic.$AWS_REGION.api.aws/v1/organizations/external_keys/$EXTERNAL_KEY_ID \
    -H 'anthropic-version: 2026-10-21' \
    --aws-sigv4 "aws:amz:$AWS_REGION:aws-external-anthropic" \
    --user "$AWS_ACCESS_KEY_ID:$AWS_SECRET_ACCESS_KEY" \
    -H "x-amz-security-token: $AWS_SESSION_TOKEN" \
    -H "anthropic-workspace-id: $ANTHROPIC_AWS_WORKSPACE_ID"
```